Four people at a fishing-forecast startup hold admin rights, and the lead engineer wrote a script that compares the trace-export settings with yesterday's copy, just to learn when a colleague changes them. She would like to retire the script.

Claude Platform has email notifications for OpenTelemetry destinations, the endpoints to which the Claude API sends spans. The organization's admins can get emails about two kinds of event:

- **Configuration:** someone adds a destination, or changes where it sends or what it sends.
- **Health:** a destination's deliveries keep failing, or the API disables it.

The first kind covers what her script was checking. The second matters because the API disables a destination after a `3xx` redirect or 24 hours of failed deliveries, and spans dropped while it is disabled aren't sent later.